**Why can't we disable Check prompts and tool calls? Another team's org can, and they also have file options that we lack.**

Your organization type is the likely reason. Organizations on a HIPAA-ready Enterprise plan, along with a few other organization types, have two restrictions in Inference hooks, the Claude Enterprise feature that sends traffic to your AI security server for a verdict. The file settings (file checks are in beta) don't show for them, and **Check prompts and tool calls** can't be turned off.

This matters most during a plan change. An organization that moves to the HIPAA-ready Enterprise plan loses any file checks it had, and the settings page gives no notice that this happened.